# How to encode project standards for writing and for review

The skills reference in the claude-code-setup plugin (anthropics/claude-plugins-official) includes two sample Claude Code skills that hold a project's standards. A skill is a folder under `.claude/skills/` with its instructions in `SKILL.md`.

**Step 1: Record the conventions as a Claude-only skill.** The sample `project-conventions` skill sets `user-invocable: false`, so users cannot invoke it and Claude applies it automatically as background knowledge when writing or reviewing code. Its content falls under three headings: Naming Conventions, Patterns and Forbidden. The forbidden list includes "No `console.log` in production code".

**Step 2: Write a checklist for pull requests.** Save it as `.claude/skills/pr-check/checklist.md`. The sample has five items:

```markdown
## PR Checklist

- [ ] Tests added for new functionality
- [ ] No console.log statements
- [ ] Error handling includes user-facing messages
- [ ] API changes are backwards compatible
- [ ] Database migrations are reversible
```

**Step 3: Add the review skill beside the checklist.** The `SKILL.md` for `pr-check` reads:

```yaml
---
name: pr-check
description: Review PR against project checklist
disable-model-invocation: true
context: fork
---

## PR Context
- Diff: !`gh pr diff`
- Description: !`gh pr view`

Review against [checklist.md](checklist.md).

For each item, mark ✅ or ❌ with explanation.
```

The setting `disable-model-invocation: true` reserves the skill for the user, and `context: fork` runs it in an isolated subagent. The two lines with an exclamation mark inject the pull request's diff from `gh pr diff` and its description from `gh pr view`.

**Step 4: Run the review.** Type `/pr-check`. The skill's instructions tell Claude to go through the checklist, give each item a ✅ or ❌, and explain the mark.